`/write-query`, a skill in Anthropic's Data Analyst plugin, includes a schema discovery step that applies when a data warehouse MCP server is connected, the connection that lets Claude query the warehouse directly. The skill tells Claude to search for tables relevant to the user's description and inspect column names, types and relationships. Claude is then to check for partitioning or clustering keys that affect performance and look for pre-built views or materialized views that might simplify the query.